**I assume that if Claude has worked out a prospect's email address rather than confirmed it, grow-pipeline just mixes it into the same send as everyone else. Right?**

That's mistaken. In the grow-pipeline skill from Anthropic's small-business plugin, an inferred contact (one whose address was inferred rather than verified) has to be flagged and approved separately from the verified contacts. The skill also tells Claude never to send to inferred addresses in the same batch as verified ones. Its stated reason is deliverability: bounces at volume damage the owner's sending domain for months, and that damage reaches the owner's real customer mail. You therefore see the inferred group on its own and decide on it separately.